Three instructions shape the model's work when an orchestration mode begins in a Claude API session. It should favor the most exhaustive, correct answer over the fastest one. It should call the Workflow tool, which runs subtasks as parallel agents, on every substantive task, matching the problem's natural decomposition and not the tool's maximum. It should work alone only when a turn is conversational or trivial. Anthropic's Python example puts all three in the enter message, the constant `MODE_ENTER`.